One limit, up to 28 days after a request is sent, appears on three platforms. A team that knows it from Claude Platform or from Claude Models on Google Cloud (Anthropic managed) will find the same value on Claude Platform on AWS. It applies to prompts, responses, and model reasoning encrypted in Anthropic's format and written to the customer's bucket. In Enterprise Frontier Safeguards (EFS, beta), that value is the retention period for Sealed Safety Data.